**The labels on Claude's diagram are cut off, and the content is too basic anyway. Am I stuck with the first version?**

The first version is only a starting point. Tell Claude what is missing, too simple or off, and it redraws the inline visual, which is the diagram, chart or tool inside its chat answer. You can have it add a layer, for example, or make a practice exercise harder. Rendering problems such as overlapping elements or cut-off labels have an equally simple remedy: ask Claude to fix the formatting. The visual can keep evolving as the conversation goes on. Inline visuals run on claude.ai web and the desktop apps, not yet mobile, on all plans while in beta.